`anthropic-version` and `anthropic-beta` are the two optional headers of Get Bundle Plugins, the beta Claude API endpoint that returns the Plugin identifiers of a Claude Tag Bundle (`GET /v1/organizations/claude_tag/bundles/{bundle_id}/plugins`). The first, `anthropic-version`, is a string. The second, `anthropic-beta`, is an array of AnthropicBeta values. In curl, they can be set like this:

```bash
-H 'anthropic-version: 2026-10-21' \
-H 'anthropic-beta: experimental-claude-tag-2026-10-21'
```